Looking through the process list on his laptop, Dmitri Kovalenko spots something called `mcpdod` that he never launched. He had been trying out `mcpdo`, the experimental MCP command-line client from the `@modelcontextprotocol/inspector` package, and wonders whether he needs a startup script to manage this process or a cleanup step to kill it.

He needs neither. `mcpdod` is the local background daemon that holds `mcpdo` connections open between commands. `mcpdo` launches it whenever it is needed and shuts it down once the last connection has closed. Nobody is expected to start `mcpdod` manually.

To see why it is still running and let it stop, Dmitri lists what is open and closes it:

```bash
mcpdo connections/list
mcpdo disconnect my-server
```

When `my-server` is the final open connection, the daemon stops after it closes.